Before Monday's planning meeting, a school operations manager wants a quick look at how Anthropic's Claude works with spreadsheets. Her staff track enrollment and supplies in Excel workbooks with many linked tabs, and she has been asked whether an AI assistant is worth trying. She has about ten minutes between appointments and would rather watch something than read a long guide.

Claude Academy has a tutorial that suits that gap. It is titled "Getting started with Claude in Excel", it is a tutorial to watch, and it takes 7 minutes. Its subject is Claude for Excel (also called Claude in Excel), the installable product in which Claude understands an entire workbook, from nested formulas to dependencies across several tabs. She can find it among the Claude Academy tutorials at https://academy.claude.com/tutorials/getting-started-with-claude-in-excel and finish it before her next appointment.